**`organization_uuid` and `organization_id`**

`organization_uuid` is a string in the Claude Compliance API's project details response (`GET /v1/compliance/apps/projects/{project_id}`) that holds the UUID of the organization the project belongs to. The same response has `organization_id`, the organization identifier as a tagged ID, which is deprecated. An excerpt shows the two formats:

```json
{
  "organization_id": "org_015eofRkKpogX7uDKUyvBTph",
  "organization_uuid": "a1b2c3d4-e5f6-4789-a012-3456789abcde"
}
```